# Worked Example: Choosing Effort for a Claude Sonnet 5.6 or Opus 5.6 Task in Java

A developer has a multiplication prompt running on Claude Opus 5.6 through the Claude Java SDK. She wants deeper reasoning than the default, and she wants to read that reasoning while tuning.

She begins with depth. On Claude Opus 5.6, Claude Sonnet 5.6 and Claude Opus 5.5, effort is the control for how deeply the model thinks. A request that names no effort gets `medium` on those models, whereas Claude Opus 5 would use `high`. The enum `OutputConfig.Effort` lists `LOW`, `MEDIUM`, `HIGH`, `XHIGH` and `MAX`, and she moves up one level to `HIGH`.

Visibility comes next. Opus 4.7+ and Sonnet 5+, along with Fable and Mythos 5/5.1/5.2, return empty thinking text by default. She therefore builds a `ThinkingConfigAdaptive`, the config that lets Claude decide when and how much to think, with its display set to `SUMMARIZED`.

```java
MessageCreateParams params = MessageCreateParams.builder()
    .model("claude-opus-5-6")
    .maxTokens(16000L)
    .thinking(ThinkingConfigAdaptive.builder().display(ThinkingConfigAdaptive.Display.SUMMARIZED).build())
    .outputConfig(OutputConfig.builder()
        .effort(OutputConfig.Effort.HIGH)
        .build())
    .addUserMessage("What is 27 * 453?")
    .build();

for (ContentBlock block : client.messages().create(params).content()) {
    block.thinking().ifPresent(t -> System.out.println("[thinking] " + t.thinking()));
    block.text().ifPresent(t -> System.out.println(t.text()));
}
```

The loop, which uses an `AnthropicClient` named `client`, prints thinking summaries with a label and answer text without one. To explore the balance of cost and quality, she keeps adaptive thinking fixed and reruns the request with other `Effort` constants.